**Q: My understanding is that Claude's Black Diamond plugin only shows account-level holdings, with nothing more granular. Is that right?**

No, it goes deeper than that. The Black Diamond plugin for Claude, which connects Claude to Black Diamond's client, portfolio, and performance data for advisors, lets users pull performance and holdings down to the tax lot. Its marketplace listing names three other kinds of lookup alongside that one. You can look up clients and accounts, track private fund activity, and review fees and transactions. An advisor could therefore find a client's account, check its holdings at the tax-lot level, and then review the fees and transactions on it.